**Q: Where does the zoom switch go for Claude's computer use? I've seen it written two different ways and I'm not sure which applies to me.**

It depends on which definition you send to the beta Messages API (`POST /v1/messages`). The single `computer_20251124` tool uses a top-level boolean, `enable_zoom`, which sets whether to enable the action that takes a zoomed-in screenshot:

```json
{
  "type": "computer_20251124",
  "name": "computer",
  "display_height_px": 768,
  "display_width_px": 1024,
  "enable_zoom": true
}
```

The computer toolset, `computer_toolset_20260801`, declares the computer tool family in one entry and controls zoom via `configs.zoom.enabled`. Zoom is on by default in the toolset, so this example turns it off:

```json
{
  "type": "computer_toolset_20260801",
  "configs": {"zoom": {"enabled": false}}
}
```

A toolset entry has no `enable_zoom` field.